Lena, a developer at a newsroom, confirmed in Terraform that her chosen Claude model can search the web, yet her request using search is rejected. She had read `capabilities.server_tools` in the `anthropic_models` data source of the Anthropic Terraform provider. Two details of that attribute are worth rechecking.

First, `server_tools` covers two server tools, web search and code execution, and its `supported` value is true when the model supports at least one of them. A true value alone does not show that web search is the supported one.

Second, the attribute describes the model. A supported tool can still be rejected for an organization, for example when an admin has turned web search off. If the model does support web search, Lena's next step is to ask her organization's admin whether it has been turned off.